The `--query` option on `az keyvault show` pulls out the vault properties to verify before you create a key for Claude's customer-managed encryption keys (CMEK) in Azure Key Vault.

```bash
az keyvault show --name <your-vault-name> \
  --query "{rbac:properties.enableRbacAuthorization, purge:properties.enablePurgeProtection, uri:properties.vaultUri, tenantId:properties.tenantId}"
```

Both `rbac` and `purge` must be `true`. When `purge` is `false` or `null`, turn on purge protection first, knowing that you can't turn it off again. Copy `uri` (the vault URI) and `tenantId` from the output.